**Can a relink be done with zero interruption to customer billing?**

Not when the connection has a refresh token. Linked billing, a feature of the Claude Platform OAuth beta, requires an unlink before the new approval in that case, and billing through the connection is off from the moment of the unlink. The gap closes when your back end successfully exchanges the code from the new approval. The customer's click on the approval page doesn't close it by itself.

You can plan for the gap, though. Before unlinking anything, agree on a time with a person who holds the Admin or Billing role in the customer's Claude organization, then carry out the unlink, the approval and the code exchange at that time.